# Briefing for administrators: Claude Code 2.1.347

**Subject:** organization-level controls in version 2.1.347 of Anthropic's Claude Code

**Company sign-in.** The release added sign-in through device management. An administrator sets `inferenceIdpOidc` and `ANTHROPIC_BASE_URL` in managed settings, the settings an organization controls for its people. Staff then sign in through the company's identity provider, and no `apiKeyHelper` script is involved.

**Skills from MCP servers.** This beta feature reached Bedrock, Vertex, Foundry and other clouds. It depends on an administrator's decision: `disableDirectMcpSkills` must be set to `false` in managed settings.

```json
{
  "disableDirectMcpSkills": false
}
```

Even with that value in place, these skills are not available in `claude -p`.

**Personal cloud environments.** Claude Code on the web gained an Owner setting for Team and Enterprise plans. It turns off personal cloud environments, after which members can start new sessions only in environments that are shared with the organization.

**Certificates (breaking).** TLS became stricter about trusted root and intermediate certificates. Two kinds are now refused: those that aren't marked as a certificate authority, and those limited to another use. The remedy is to reissue them and remove old copies.

**What needs action.** Company sign-in, MCP skills and the Owner setting are options that wait for an administrator or Owner to configure them. The certificate rule comes with the update, so an organization that trusts affected certificates has reissuing work to do.